Optional members of `browser_toolset_20260801`, Claude's browser use toolset, number four. Enabling all four adds about 880 input tokens to the definition overhead of about 6,600 that the default members carry. The count can also move down, because disabling members with `configs` reduces it. For a given configuration, the token counting endpoint provides an estimate in advance, and the `usage` object of the response gives the exact count for the request.